# Code review: a `WorktreeRemove` script for Claude Code

The team's `WorktreeCreate` hook makes a git worktree on a new branch. This script was proposed for the `WorktreeRemove` hook, which Claude Code runs when it cleans up such a worktree:

```bash
#!/bin/bash
WT=$(jq -r .worktree_path)
rm -rf "$WT" || true
exit 0
```

**The deletion is unguarded.** A removal hook should first look for uncommitted work and for a mounted disk beneath the directory. `rm -rf` erases files on a mounted disk along with everything else. Claude Code's own change detection relies on git, so it would also miss unsaved work if this hook were reused for a worktree outside a git checkout.

**Failures are hidden.** The script reports success even when deletion fails. After exit 0, Claude Code does not fall back to git, and someone has to remove the leftover directory by hand. A non-zero exit while `worktree_path` still exists marks the removal as failed, with the worktree kept on disk.

**The branch is left behind.** Claude Code knows only the path that `WorktreeCreate` returned, so it never deletes a hook-created worktree's branch. The removal hook has to do that.

Revised version:

```bash
#!/bin/bash
WT=$(jq -r .worktree_path)
[ -z "$(git -C "$WT" status --porcelain)" ] || { echo "uncommitted work" >&2; exit 1; }
if mount | grep -qF " on $WT"; then echo "mounted disk" >&2; exit 1; fi
BRANCH=$(git -C "$WT" branch --show-current)
COMMON=$(git -C "$WT" rev-parse --path-format=absolute --git-common-dir)
git -C "$COMMON" worktree remove "$WT" || exit 1
git -C "$COMMON" branch -d "$BRANCH"
```

If the last line fails, the script exits non-zero after the directory is gone, and Claude Code still counts the worktree as removed.